**Tabletop exercise: months of exit status 0 and a question about last spring**

*Scenario.* A team runs `axt-verify run` every hour against its Access Transparency log, the beta, append-only record that Claude Platform serves through the Compliance API. Every run has ended with status `0`. The facilitator asks whether that proves a four-month-old event still appears unchanged on the Activity Feed.

*First answer from the room:* "Yes, `run` is the full check."

*Correction.* `run` is the full check, but its pass over the feed has a window. It starts 7 days, measured by `created_at`, before the newest event that the previous run read. It rebuilds each event's leaves (the log entries derived from the event) and verifies an inclusion proof against them. The window exceeds the feed's 2-business-day delivery time, so late and out-of-order events are picked up, and `--overlap` changes its length. A four-month-old event lies outside the default window.

*Second answer:* "Then use `events FILE` on our export."

*Correction.* That command shows that the kept copies are still committed in the log under the current checkpoint. It never reads the feed, so a removal or rewrite there stays invisible to it. `checkpoint` would not help either, since it performs only the checkpoint and append-only steps. The team has to export that date range again and compare it with the kept copies. The re-export can go through `events FILE` as well.

*Facilitator's follow-up.* Status `0` says that nothing failed. Not-logged events, and pending events in `run`, are reported without failing the run. An event may lack `transparency_log_leaf_index` only if the organization was not enrolled in Access Transparency or the event predates the log's creation.

*Actions recorded.* Keep exported events, and review the not-logged list in the summary or `--json` output.